**Registering the refusal fallback middleware on the Claude client**

The client-side refusal fallback middleware (beta) should be registered on the Claude SDK client. Placed there, it receives a request before a cloud platform's client rewrites it. Its position relative to your other middleware also has an effect: each retry that it sends to a fallback model passes only through middleware registered after it. Anything registered earlier does not handle the retries.